Ines leads an analytics team and has been told to "pull in the company's library from claude.ai" for Claude Code. Some of her analysts live inside sessions and others prefer shell commands, so she wants instructions for both groups.

Either route adds a claude.ai marketplace, a plugin catalog that claude.ai lists. Both need Claude Code v2.1.273 or later and terminal sessions where plugins sync from the claude.ai account.

Inside a session, an analyst runs `/plugin`, goes to the **Marketplaces** tab, and selects the claude.ai marketplace to add it.

From the shell, the analyst lists marketplaces, finds the name under `From claude.ai:`, and passes it with the `--claudeai` flag:

```bash
claude plugin marketplace list
claude plugin marketplace add --claudeai claudeai-organization-library
```